# How to update an MCP client's OAuth flow for the 2026-07-28 revision

The 2026-07-28 revision of the Model Context Protocol (MCP) specification tightened several steps of client authorization. The steps below follow the order in which a client meets them.

1. **Discover the metadata.** Use the well-known URI suffix `oauth-authorization-server`. This is the default suffix from RFC 8414, and SEP-2351 named it as the one that MCP uses for authorization server metadata discovery.

2. **Compare issuers.** Check the `issuer` value in the metadata against the issuer identifier that you used for the lookup. If they differ, the client MUST NOT use that metadata.

3. **Register correctly.** When you use Dynamic Client Registration, send an appropriate `application_type`. SEP-837 made this a requirement in order to avoid OpenID Connect redirect URI conflicts. The same revision deprecated Dynamic Client Registration in favor of Client ID Metadata Documents and kept it for authorization servers that do not support them.

4. **Declare refresh tokens.** A client that wants refresh tokens SHOULD include `refresh_token` in its `grant_types` metadata (SEP-2207). MCP servers, for their part, SHOULD NOT put `offline_access` in the `WWW-Authenticate` scope or in their Protected Resource Metadata.

5. **Check `iss` before using the code.** Authorization servers SHOULD add the `iss` parameter to authorization responses, as RFC 9207 describes. When `iss` is present, the client MUST validate it against the issuer it recorded, and must do so before redeeming the authorization code. When `iss` is missing and the authorization server advertises support for it, the client MUST reject the response (SEP-2468).